**`~/.claude` as Claude Code's data directory**

`~/.claude`, in your home directory, is more than a place for configuration files you author, such as `settings.json` and `CLAUDE.md`. Claude Code also writes application data there as you work. That data consists of transcripts, prompt history, file snapshots, caches, and logs. On Windows the same directory is `%USERPROFILE%\.claude`.